The prune and context editing, two context lifecycle levers, each reduced how much of the prompt was served from the prompt cache in Anthropic's long triage runs on Claude Sonnet 5. With either lever, 85% of prompt tokens over the whole run were cache reads, against 95% with no lever added. For the prune, Anthropic also split the figure by position: 89% of prompt tokens were read from the cache on the first request after a task boundary, and 81% on the other requests.